The zoom-oauth skill in the partner-built Zoom plugin (anthropics/knowledge-work-plugins) attaches three notes to migrating a Zoom app from classic (legacy) scopes to granular (fine-grained) scopes. No review is needed if the app is only migrating or reducing its scopes. Existing user tokens continue with classic scope values until re-authorization. New users get granular scopes after the migration.